**Q: Base URL and required headers for BigQuery REST calls from the claude-tag-plugins bigquery plugin?**

The bigquery-api skill in Anthropic's claude-tag-plugins repository roots every BigQuery REST API endpoint at `https://bigquery.googleapis.com/bigquery/v2`. Most endpoints are scoped to a project, so their paths continue with `/projects/{project}/...`. The headers are:

```
Authorization: Bearer ${BQ_TOKEN}
Content-Type: application/json      # on any request with a body
```

`Authorization` goes on every request. According to the skill, the runtime injects the bearer value, so a placeholder such as `${BQ_TOKEN}` is fine. `Content-Type: application/json` is needed on any request that carries a body.